**What does Fred from Fireflies actually hand back, and can it do things or only write them up?**

It can do both, according to the Fireflies listing in the Claude marketplace. Fred, the Fireflies AI assistant that comes with the connector, returns finished work in one of several forms: an answer, a report, a brief, a follow-up draft or a PDF. The listing also says that Fred acts when you ask it to. The actions it names are sending a message, booking a meeting and updating a record in a connected app. Using Fred requires keeping the Fred permissions checked when you connect, and its sessions can use your AI credits.